"13 years to 24 hours: How I used Claude to solve a problem I had no business solving" is a session at Code with Claude. Its description says it tells the story of a marketing hire at a wholesale cigar company who used Claude Code to out-ship his dev agency. The description calls him "the most effective engineer his company never hired." Alongside that account, the session presents a four-part framework, which the description says anyone can borrow.